A freight-quoting assistant occasionally gets 503 `overloaded_error` from the Claude API, and its developer worries that shipping brokers are being charged for answers they never saw. For now the app gives up at the first failure.

The assistant bills brokers through linked billing, a beta Claude Platform OAuth feature that charges a customer's own Claude organization. In this setting, the 503 means that the Claude API was unable to confirm whether it can bill the customer. It did not serve the request, and it did not bill it. Requests that bill no customer can get the same error when the Claude API can't read the billing settings of the developer's organization.

The right response is to retry with backoff. When the response includes a `retry-after` header, the app should wait at least that long before trying again.